Partway through a long job, an application may want to tell Claude how the work is going without ending the tool call. With async tools on the Messages API (Claude Opus 4.8 and newer models), it sends another `tool_result` block for a call that it already answered once, using the same `tool_use_id` and keeping `status: "running"`. Because of that status the call isn't closed, and the final result still comes afterward. Such a block, both late and running, is called a progress update.